Sofia, a data engineer, jumps between a dozen repositories. In each new one she sets up Claude Code the same way: the same allow rules, the same model, and a script that notifies her. She keeps a note with the steps so she doesn't miss any.

All of it can live once in `~/.claude/settings.json`. This file has the same format as a project's `settings.json`, covering permissions, hooks, model and environment variables, and it is meant for settings wanted in every project. Allow rules, a preferred model and a notification hook (a hook runs your script at a specific point in a session) are typical contents.

It ranks below the project's settings files, the `--settings` flag and managed settings. A project that sets its own `model` therefore overrides hers, while most lists, such as `permissions.allow`, merge.